List Workspaces, the Claude Platform Admin API endpoint for enumerating an organization's workspaces, is paginated, and the Anthropic Python SDK fetches further pages automatically as you iterate. With Admin API credentials in place, this loop continues past the tenth workspace, since `limit=10` only sizes each page:

```python
import anthropic

client = anthropic.Anthropic()

for workspace in client.organization.workspaces.list(limit=10, include_archived=False):
    print(f"{workspace.id}: {workspace.name}")
```

The organization's default workspace won't be among the results. The endpoint includes it only when `include_default=true` is passed.